Priya is a second-year associate at a buyout fund, and her calendar shows a call tomorrow with a former industry executive who knows a target company well. She wants a quick way to get ready for it from inside Claude.

The private-equity vertical plugin in Anthropic's GitHub repository anthropics/financial-services includes a slash command for this, `/dd-prep`. Its description reads "Prep for a diligence meeting or expert call", so it covers her call as well as other diligence meetings. The command's argument hint gives its two arguments in order:

```
/dd-prep [company name] [meeting type]
```

Priya types `/dd-prep`, then the target's name, then "expert call" as the meeting type. The repository states that its agents draft analyst work product for review by a qualified professional, so she checks the result before relying on it.